A Creative Exploration prize from a hackathon, an event where participants build projects in a short time, is the last item mentioned in one Code with Claude session description on claude.com. It follows a list of music products and of the areas where Claude was used by a company in Estonia that has zero employees. The session citing this award is "I built an entire music tech company with Claude".